**`AsyncStreamResponse` and its `subscribe()` method**

`AsyncStreamResponse`, fully named `com.anthropic.core.http.AsyncStreamResponse`, is the asynchronous counterpart of `StreamResponse` in the Anthropic Java SDK. An asynchronous client's `createStreaming` call produces it. You read the chunks of the Claude API response by giving `subscribe()` a callback, which receives each chunk. Calling `async()` on a synchronous `AnthropicClient` is one way to reach the asynchronous version of the method.

```java
// client is an AnthropicClient, params is a MessageCreateParams
client.async().messages().createStreaming(params).subscribe(chunk -> IO.println(chunk));
```